# Briefing: controls in the Claude Cookbooks `pr_review_crew` recipe

The `pr_review_crew` recipe in anthropics/claude-cookbooks, titled "Unblocking code review with the Claude Agent SDK", lets agents run commands and patch a pull request's code. It limits them while they work and checks their patches afterward.

## While the agents work

Three mechanisms apply: hooks, auto mode and a jail.

- **The hook.** A `PreToolUse` hook, which is a check made before a tool call goes ahead, refuses two things: reads outside the session's folders, and edits to tests.
- **Auto mode.** The riskier calls are reviewed by auto mode.
- **The jail.** A shell prefix causes every command to run inside a bubblewrap jail, an isolated environment that has no network and no API key. The recipe's own test runs take place in that same jail.

## After a patch is written

The patcher is the agent that fixes each proven bug, and a proving test is the failing test that demonstrated the bug. Code checks the patcher's output, and a fix stands only if all four of these conditions hold:

1. Its proving test passes.
2. No other test breaks.
3. No protected file changed.
4. The patch changes something.

A patch that meets three conditions and misses the fourth does not stand.

The two sets of controls act at different moments. The hook refuses an edit to a test when the agent attempts it, while the four conditions are applied to the resulting patch.